A product manager at a utility company has one Claude agent behind two front ends, a phone line and a website chat, and his dashboard shows a single "average response time" for both. Callers hang up during silences that the average hides.

The Claude Cookbook's latency optimization guide for the Claude API handles a similar setup with one metric per product. Its fictional insurer, Acme, requires at least 95% of tasks correct everywhere. The voice phone line can't tolerate long silences, so it is judged on p90 time to first token (TTFT, the wait before any response appears). The chat agent accepts longer sessions on hard cases, so it is judged on p50 time to last token (TTLT, the wait for the entire final response).

He can split his dashboard the same way, choosing thresholds for his own users, because Acme's targets are only an example.